When user settings and a project's `.claude/settings.json` disagree in Claude Code, three entries resolve in favor of the user as of version 2.1.353. That priority has a limit, because it doesn't extend over `settings.local.json`. The three user-level entries that the release changed are `disableAllHooks`, `disableSkillShellExecution` and `"skipWebFetchPreflight": false`.